**A skill's automation is missing from the list**

Hannah, a technical writer, built a Claude Code skill for release notes. In the skill's frontmatter she declared a command that should run automatically while Claude works. She starts a fresh session, opens the list of configured commands, and hers isn't there.

That command is a hook, a shell command that Claude Code runs at a specific lifecycle event, and the list is the `/hooks` menu. The menu doesn't list hooks from a skill that hasn't been invoked in the current session, so its absence in a fresh session is expected. Hannah should invoke the skill, or ask Claude to invoke it, and then run `/hooks` again.

If `/hooks` still doesn't show the hook after that, another cause is at work. Two to check are frontmatter that didn't parse and the limits that apply to skill hooks.